**Estimating room for a long conversation**

Sizing a long multi-turn conversation on the Claude API means accounting for more than the text that users see. Claude's reasoning takes up part of the context window too, and models differ in which reasoning blocks from previous turns they keep, so an estimate made for one Claude model may not carry over to another. Whatever the model keeps, the application still returns assistant turns unmodified. The feature behind both effects is thinking, and Anthropic's reference on thinking context and caching gives the per-model details.